**Q: Claude Code mod, need something animated that reacts to the mouse. Which element?**

Use `Client`. Among the interface elements that a Claude Code mod can draw, `Client` is the one intended for animation and pointer input. It marks out a region, and the drawing inside that region is done by a second file of your mod, separate from the code that returns the element. Its props are listed in the mod type declarations.

It helps to keep it apart from `Image`, the element for showing a PNG or raw pixels in the terminal and the Desktop app. If all you need is to display a picture, `Image` covers that. When the content has to move or respond to a pointer, write the second file and draw with `Client`.